Houseplant-care reminders are the core of one developer's small app, and its backend uses a hand-written HTTP layer rather than an SDK. The developer has subscribed to Claude through Google Cloud but doesn't know what address to post chat requests to.

Claude Models on Google Cloud (Anthropic managed) is the Claude API, run by Anthropic and reached through a Google Cloud project. Its base URL carries three values: the project, a location and the workspace.

```text
https://claude.googleapis.com/v1/projects/{project}/locations/global/workspaces/{workspace}/invoke
```

Fill in the project ID and the workspace ID, which starts with `wrkspc_`. Then add the ordinary Claude API path to the end. The Messages API, which the plant app needs, ends up at `.../invoke/v1/messages`:

```text
https://claude.googleapis.com/v1/projects/my-project-id/locations/global/workspaces/wrkspc_01AbCdEf23GhIj/invoke/v1/messages
```

Organization-level, user profile and `/v1/compliance/` routes use a different base URL that has no workspace in it.